Two years of small fixes have gone into a CLI that scores a newsroom's Claude headline suggester, and the maintainers worry that `/claude-api build-eval` will throw it away. It will not: the Claude API skill's eval workflow keeps an existing runner, and `runner-scaffold.mjs` is only for projects with nothing to adapt.

Keeping the CLI carries one condition. Before the hillclimb loop (`/claude-api hillclimb`, which adds variants such as `v1` and `v2`) starts, the CLI is checked for the same properties that the scaffold has. These include flags for variant, model and repetitions (`--variant`, `--model`, `--reps`), rep-aware filenames with resume, backoff, a per-case wall-clock ceiling, a failure sidecar, and the harness-integrity gate, a sha check on the runner's files that only the user can approve.